**Lab exercise: read a self-hosted queue and extend the output (Python SDK)**

*Setting.* You have a self-hosted environment in Claude Managed Agents, a beta feature (header `managed-agents-2026-04-01`). Work on a machine other than the worker host, authenticated with your organization API key. Putting `ANTHROPIC_API_KEY` on the worker host would expose it to agent tool calls.

*Step 1.* Set `ANTHROPIC_ENVIRONMENT_ID` and run:

```python
import os

import anthropic

client = anthropic.Anthropic()

stats = client.beta.environments.work.stats(os.environ["ANTHROPIC_ENVIRONMENT_ID"])
print(f"depth={stats.depth} pending={stats.pending}")
```

The environment ID is the sole argument. The call corresponds to `GET /v1/environments/{environment_id}/work/stats`. Its companion for operations tooling is `POST /v1/environments/{environment_id}/work/{work_id}/stop`, which stops a session. Claiming work and keeping it alive belong to the worker helpers, so your script never touches those endpoints.

*Step 2.* Add a line that reports liveness:

```python
print(f"workers_polling={stats.workers_polling}")
```

*Step 3.* Answer from your output.

1. **How much work is unclaimed?** Read `depth`. It is the number to scale the worker fleet on, or to alert on as backlog. C# and Go call it `Depth`.
2. **Are workers alive?** Read `workers_polling`, the count of workers that polled during the last 30 seconds. Java and PHP spell it `workersPolling`, and C# and Go spell it `WorkersPolling`.
3. **Is a worker stuck?** Run the script several times and watch `pending` (`Pending` in C# and Go), the items claimed but not yet acknowledged. The helpers acknowledge before they process, so healthy readings hover near zero. A non-zero value that persists points to a worker that stalled after claiming, and it is what an alert should fire on.